**Deny, Deliver and Always deliver buttons in VS Code**

Deny, Deliver and Always deliver are three buttons that Claude Code 2.1.333 added to its VS Code extension. They are the choices offered for held messages that come from other sessions. The same version also added a Sign in link in VS Code, placed on the error that is shown when the Claude apps gateway no longer accepts the user's session.